**I'm new to this. My company builds a product on Claude, so how would we find out whether we can offer zero data retention with Enterprise Frontier Safeguards, and where do we start?**

If your company is eligible, you should hear about it through a notification. Anthropic said on December 17, 2026 that companies eligible to offer zero data retention with Enterprise Frontier Safeguards, shortened to EFS ZDR, would be notified, and that the notice would carry instructions on how to get started. For the setup itself, Anthropic directed readers to the developer docs. The capability, which lets companies building on Claude extend zero data retention to their eligible customers, was in beta when Anthropic made that statement.